The Clinic Wait Time Project, Part 3, an exercise in Claude Academy's "AI Fluency for Builders" course, continues after the learner has rebuilt a clinic app with AI against a design spec. The learner critiques the result with two questions: where did AI nail it, and where is it technically correct but experientially flat? A quick accessibility audit follows, and the learner documents what AI missed.